A member doesn't have to be a Primary Owner, Owner, or Admin to view Claude Desktop usage figures in a third-party (Desktop 3P) deployment. Those three roles have access, and so does anyone whose role from the **Admin roles** page carries the **Analytics** permission. On claude.ai, clicking **Analytics** in the user menu leads to the figures, as does navigating through **Organization settings > Desktop 3P**. The destination in both cases is the page called **Desktop usage**.